# Annotated listing: a time-sensitive Claude Messages API request in Python

The listing sends customer feedback to Claude Haiku 5.5 through the Python SDK and prints a brief summary. It is tuned for low latency, the time between processing a prompt and finishing the output.

```python
import anthropic

client = anthropic.Anthropic()

message = client.messages.create(
    model="claude-haiku-5-5",
    max_tokens=1024,
    output_config={"effort": "low"},
    messages=[
        {
            "role": "user",
            "content": "Summarize this customer feedback in 2 sentences: [feedback text]",
        }
    ],
)
print(next(block.text for block in message.content if block.type == "text"))
```

| Part of the code | What it does |
|---|---|
| `model="claude-haiku-5-5"` | This ID selects Claude Haiku 5.5. |
| `output_config={"effort": "low"}` | Effort is the main speed and cost control for Claude Haiku 5.5, and no level is faster or cheaper than `low`. |
| `max_tokens=1024` | The value is large enough to leave room for thinking. |
| `in 2 sentences` | The prompt asks for a short reply and expresses the limit as a sentence count. |
| `block.type == "text"` | The expression finds the text block by its type and prints its `text`. |

The wording of the length limit is deliberate. Telling Claude outright to be concise, or to reduce its verbosity, yields shorter responses and therefore less waiting. A sentence or paragraph limit does this more effectively than an exact word count or a word maximum, since LLMs count in tokens and not in words.

The listing represents a late stage of development. The better sequence is to get a prompt performing well first, free of constraints on model or prompt, and only then to apply settings like these. A developer who begins with the speed-tuned version might never see what top performance on the task looks like.